`user_message_uuids`, the plural companion of `user_message_uuid`, was added in version 0.3.259 of the Claude Agent SDK for TypeScript. It appears beside the singular field on a turn's first reply frame and on the turn's result message. Its value lists every user message that the turn answered. When several user messages were merged and received one reply, the list lets the host application match that reply to each of those messages.